**Gated or not gated: actions in the regulatory-legal `comments` skill**

A consequential-action gate is a checkpoint in the `comments` skill of the regulatory-legal plugin (Anthropic's claude-for-legal repository). It applies to some actions on an NPRM, a notice of proposed rulemaking, and leaves others alone.

| Action | Gate required? |
|---|---|
| Viewing the tracker | No |
| Deadline reminders | No |
| Logging "not-filing" or "waived" | No |
| Logging "filing" | Yes |
| Producing a comment letter or regulator-response draft for submission | Yes, always |

All three decision values are entered the same way, with a command such as `/regulatory-legal:comments --decide CMT-001`, the chosen value and a brief rationale, which updates the tracker. Only "filing" meets the gate.

For a gated action, the skill tells Claude to read `## Who's using this` in `~/.claude/plugins/config/claude-for-legal/regulatory-legal/CLAUDE.md`. When the role is Non-lawyer, Claude asks whether an attorney has reviewed the matter. It must not log the filing decision or produce a submission-ready draft without an explicit yes.

The skill gives the non-lawyer its reasons. A comment or response submitted to a regulator publicly states the company's position and goes on the record in the rulemaking or enforcement matter. The positions it takes bind the company and can be used against it in subsequent proceedings.

Someone stopped at the gate without a lawyer is pointed to a professional regulator's referral service, which the skill calls the fastest starting point. In England & Wales that is the SRA or Bar Standards Board. In the US it is the state bar. In Scotland, Northern Ireland, Ireland, Canada and Australia it is the Law Society, and elsewhere it is the jurisdiction's equivalent.